An astronomy club's agent prints enormous star tables. Following a halt, its session reports activity all evening while producing nothing new.

The likely cause, in a Claude Managed Agents (beta) session with async tools, is paused scripts. After a stop other than the budget, the server can pause scripts because the agent has a lot of unread output. Unless a call waits on you, the primary thread then stays `running` until you send a message or an interrupt, so send one of them. If you send neither for a few hours, the server sends a `session.error` event and the thread goes idle with `retries_exhausted`.

One stop behaves otherwise. After an `exhausted` error from outside a model request (a `session.error` whose `retry_status` type is `exhausted`), the server ends the paused scripts, as it does on a subagent's thread.